The initiating-coverage skill, found in Anthropic's financial-services GitHub repository, states the dependencies among the five tasks that build an equity research initiation report. Task 1 (company research) has no dependencies and can run anytime. Task 2 (financial modeling) can also run anytime and just needs historical data, and Tasks 1 and 2 can run in parallel. Task 3 (valuation) requires Task 2. Task 4 (chart generation) requires Tasks 2 and 3. Task 5 (report assembly) requires Tasks 1, 2, 3 and 4.